Cost rises with thoroughness when Claude reviews GitHub pull requests through Code Review on a Team or Enterprise plan. The fastest and cheapest option is a lighter pass called Quick. The most thorough option, which is also the slowest and most expensive, is called Deep. Between them is the default, Standard, which balances depth, speed, and cost. These three options are the review levels.